A log line such as `Estimated input cost: $0.0480` tells a developer what the input of a pending Claude API request should cost, in dollars to four decimal places. That example corresponds to 12,000 tokens for `claude-opus-5-6` at $4 per 1M. Output is left out of the number, and the number is an estimate. With the TypeScript SDK, the line is produced by a `client.messages.countTokens` call, one multiplication and `toFixed(4)`.

```typescript
const countResponse = await client.messages.countTokens({
  model: "claude-opus-5-6",
  messages: messages,
  system: system,
});

const estimatedInputCost = countResponse.input_tokens * 0.000004;
console.log(`Estimated input cost: $${estimatedInputCost.toFixed(4)}`);
```